**Q: So if I add the marketing flow with commerce-builder, the starter evals check that the agent drafts a campaign without actually launching it?**

Yes. For the `marketing-campaigns` merchant flow, the `/add-commerce-flow` command of the commerce-builder Claude Code plugin (repository anthropics/commerce-agents) says eval cases should pin that a campaign is staged and never launched. The flow's staging tool is `stage_campaign`. A second behavior belongs in the same starter set: performance claims follow a campaign read. The flow's tool list also includes `get_campaign_performance` and `get_listing`. Claude writes these cases into the project's `evals/` directory as part of Step 4 of the command.